# The four Claude API tools with the narrowest property support

Tool definitions in the Claude API can be tuned with six optional properties. `defer_loading` and `cache_control` concern loading and prompt caching, `allowed_callers` concerns who may call the tool, and `strict`, `input_examples` and `eager_input_streaming` concern inputs. Support depends on the tool type, and four Anthropic-provided types account for most of the exceptions.

**The wait tool, `wait_20261101`.** This client tool, part of async tools, has the shortest list. It takes `cache_control`, and the API returns a 400 error for any of the other five.

**The client toolsets, `computer_toolset_20260801` and `browser_toolset_20260801`.** Each is a single entry declaring a fixed set of member tools. Neither supports `strict` or `input_examples`. They do accept `allowed_callers`, but only as `["direct"]`, which rules out calls from a code execution sandbox.

**The MCP connector, `mcp_toolset`.** This server tool requires a beta header that your platform accepts. It supports neither `strict` nor `allowed_callers`.

Two patterns follow from reading the group together.

First, these four are exactly the tools excluded from strict tool use. The `strict` property makes tool names and inputs follow your tool definitions, and every other Claude API tool accepts it. One further condition applies to user-defined tools: `strict: true` can't be paired with a code execution caller in `allowed_callers`.

Second, `cache_control` reaches all four. It places a prompt-cache breakpoint at a tool definition and is available on every tool, as long as that tool isn't deferred with `defer_loading: true`. On the two toolsets it goes on the entry, and it should be left off an entry whose members defer.